**`ANTHROPIC_BASE_URL`, `ANTHROPIC_WORKSPACE_ID` and `ant beta:worker` on Google Cloud**

`ANTHROPIC_BASE_URL` and its flag `--base-url` aren't used when the `ant` CLI calls Claude Models on Google Cloud (Anthropic managed). `ANTHROPIC_WORKSPACE_ID` and `--workspace-id` cause more trouble: they send a header that the platform refuses, so the variable must be unset and the flag omitted. The command `ant beta:worker` isn't supported there. Use the latest `ant`, 1.43.0 or later.

```bash
unset ANTHROPIC_WORKSPACE_ID
```